`POST /v1/user_profiles` is the Create User Profile endpoint, part of the Claude API's beta user profiles resource. A platform that builds on Claude calls it to register one of its end customers. The response carries an ID for the new profile, and the platform sends that ID on the requests it makes on that customer's behalf. The customer can be an individual end-user of the platform's product or a company to which the platform resells Claude access.

```
POST /v1/user_profiles
```